Dana manages a small tutoring platform built on the Zoom Video SDK for Windows. Her teachers want sessions saved so students can rewatch lessons, and she asks her developer whether Zoom has working example code for this. The developer opens the Video SDK Windows samples reference in the Zoom plugin, which lives in the partner-built/zoom-plugin folder of the anthropics/knowledge-work-plugins repository. Its "Recording & Streaming" category holds exactly two samples. `VSDK_CloudRecording` covers Zoom cloud recording, including starting and stopping it, so it matches Dana's request. The other entry is `VSDK_RTMSDemo`, an RTMS integration sample that the reference describes as "Real-time messaging service". Both samples belong to Zoom's official repository at https://github.com/zoom/videosdk-windows-rawdata-sample, so the developer goes there and begins with `VSDK_CloudRecording`.